Someone who wants to walk into next week with an agenda and background ready for each meeting can get that from Claude Cowork. The Claude Academy walkthrough for this need carries a time estimate of roughly 10 minutes and goes by the title "Prep call look-ahead". Its result is a week-ahead document in which every upcoming meeting has its context gathered and a short agenda drafted.